When a task in Claude Code will reach beyond two or three files, it helps to see Claude's intentions before any edits happen. One way is to type, "Before changing anything, list the files you'll touch and what you'll do in each." Ordinary language is enough to adjust the list that comes back, such as "skip `legacy/`, and don't touch the tests yet", and Claude can then be allowed to carry out the work. The other way to get a plan up front is to switch to Plan Mode.